Before opening a pull request, Ben wants his invoice-export code tidied: duplicated helpers merged, tangled branches made plainer, wasteful steps trimmed. His tests pass, and he isn't asking for a search for defects.

In Claude Code, `/simplify` does this job. Version 2.1.154, released May 28, 2026, changed the command to run a cleanup-only review covering reuse, simplification, efficiency, and altitude, and to apply the fixes. Before that release, `/simplify` ran the full bug-hunting review of `/code-review --fix`.

The change left Ben with two separate commands:

```
/simplify
/code-review --fix
```

The first cleaned up and applied its fixes. The second was the bug-hunting review. Anyone who had relied on `/simplify` to find bugs needed to note that, from 2.1.154, it no longer ran that review.